Being on a claude.ai Team or Enterprise plan isn't enough by itself to submit a plugin for listing; a role with permission to submit is needed too, and Owner is one such role. Every submitter, on any plan type, has to be on a paid claude.ai plan. These are the first things to confirm before sending a Claude Code plugin to Anthropic's directory, the catalog for claude.ai and Cowork users.